The Propper plugin for Claude, an e-signature plugin for creating, sending and tracking agreements, includes a connector that is also named Propper. The connector's address is `mcp.propper.ai`. In the plugin's Claude marketplace listing, it appears first under "What's included", with the description "Connects to mcp.propper.ai", ahead of the skills for agreement work.